**Why nothing is inspected right after enabling Inference hooks**

An organization that once enforced verdicts from its AI security server, and then enables Inference hooks again, will find that no content is being checked. Inspection resumes only after someone switches **Enforce verdicts** on again. The cause is the enabling step itself, which opens up the settings page and resets enforcement to off every time. In claude.ai, Claude Enterprise organizations find that step at **Organization settings** > **Data and privacy** > **Inference hooks**, labeled **Allow for your organization**.